Recurring work can be scheduled so that a workflow runs at times picked by the business owner. The choice of schedule belongs to the owner, and it can be set for each workflow. Anthropic offers this through the plugin for Claude for Small Business, its set of connectors and ready-to-run workflows, which operates inside Claude Cowork, the desktop app where Claude works with files and connected tools.